Every Monday, Hana opens her coffee subscription company's inbox to the same pile: people asking where their package is, wanting to send something back, pausing their monthly delivery, or fixing a typo in a shipping address. She wants to know whether a helpdesk is commonly used for this kind of work.

Richpanel, a helpdesk with AI agents listed in the Claude marketplace as Richpanel AI, names these jobs among what its customers use it for. According to Richpanel, they include order tracking and "where is my order" questions; returns, exchanges and refunds; and subscription changes, pauses and cancellation saves, meaning efforts to keep a subscriber who is about to cancel. Richpanel also lists order edits, specifically address changes and size and color swaps. Each item in Hana's Monday pile falls under one of those categories.